**Q: We use the advisor tool on the Claude API, and the advisor model writes much more than we need. Can we shorten its answers to save time and money?**

Set `max_tokens` on the advisor tool definition, that is, `tools[].max_tokens` on the advisor's entry in the `tools` array. The advisor tool has supported this parameter since June 2, 2026. It caps the output of the advisor model, and the cap applies to each call.

Placement matters: the value belongs inside the advisor tool's definition. Capping reduces latency and output token cost, and it's intended for workloads like yours that don't need full-length advisor responses.